Helen directs research and development at a company whose staff include bench researchers, the people who manage research data, and several group heads. She is deciding who should hear about a new way to reach the company's research platform from Claude, and she would like to know which roles it was made for.

The Benchling connector for Claude names three audiences: scientists, informaticians and R&D leaders. That covers all three groups on Helen's list, herself included. According to its listing in the Claude marketplace, the connector gives these people "access to purpose-built research intelligence without leaving their workflow." It does so by bringing Benchling's scientific AI directly into Claude. Helen's announcement should mention one condition: AI Chat must be enabled in the Benchling account.